**Q: I run programs at a nonprofit and we usually plan for pilots failing. Did the IRC run into problems because its Claude pilot succeeded?**

It ran into new questions. Discussing the International Rescue Committee's (IRC) Burkina Faso pilot, which used Claude to build offline health-data dashboards, Kristy Crabtree told Anthropic: "We have traditionally always been worried about what if something doesn't work out. Now we have to worry about what if something does work." Crabtree, the IRC's Global Lead of Technology for Programs, explained that AI adoption will spread organically. She called that what you want, but said it also brings up new governance questions. According to her, the IRC is addressing those questions at two levels, centrally and within its local programs.